**Withdrawing a plugin during a security review**

A reviewer in a Claude Enterprise organization may decide that members should not have a flagged plugin while its files are examined. The choice turns on whether the action should be undoable and on who owns the plugin. For an organization-owned plugin, there is a way to withdraw it that can be reversed. A permanent way also exists. These are the two removal options for a review workflow built on the Plugins API.